Someone who created their account on claude.ai in a browser and now wants it on a phone only has to log in to the Claude mobile app with the email address they already use. The same approach applies to other devices: entering the email address from the usual device is what gives access to the same Claude account.